Building a targeted Sumo Logic log query is helped by knowing which partitions, custom fields and field extraction rules the environment has. Claude can discover all three through the Sumo Logic plugin from the Claude marketplace, which provides one tool for each under the `discovery` prefix:

```
discovery___listPartitions
discovery___listCustomFields
discovery___listExtractionRules
```